**toolRunner helpers: release history in the Anthropic TypeScript SDK**

The `toolRunner` helpers entered the Anthropic TypeScript SDK client in version 0.63.0, dated 2025-09-17. Version 0.64.0 followed on 2025-09-26 and let `toolRunner` take custom headers. More than six months later, on 2026-04-07, version 0.84.0 added support for `AbortSignal`, the standard JavaScript interface for signaling cancellation, to the tool runner.